Who a campaign speaks to and what it says are handled back to back in briefs from Anthropic's Marketing plugin. For the audience, the brief records a primary and, where applicable, secondary segment, pain points and motivations, the places they spend time, and whether they are at the awareness, consideration, or decision stage. For messaging, one sentence carries the core message, 3-4 supporting messages address pain points, each message gets proof points, and channel variations are added if tones must differ. The campaign-plan skill calls these parts Target Audience and Key Messages.